A school registrar asks for a workbook containing an alphabetical list of clubs with no repeats, plus a column that pulls each student's homeroom from another table. Newer Excel functions seem like the obvious fit.

Anthropic's xlsx skill, in the anthropics/skills repository, tells Claude never to use `XLOOKUP`, `XMATCH`, `SORT`, `FILTER`, `UNIQUE` or `SEQUENCE`. The skill checks formulas by recalculating them in LibreOffice, and the runtime's LibreOffice cannot evaluate these six. Even a LibreOffice that can evaluate them fills only the top-left cell of their result, because a file written by the Python package openpyxl has no spill metadata.

The skill names two alternatives. Lookups, such as the homeroom column, use `INDEX`/`MATCH`. Sorting, filtering and de-duplicating happen in Python before the cells are written, so the club list goes into the sheet already ordered and free of repeats.